Malformed input is rejected by the sample URL check that Anthropic gives for Claude's browser toolset (beta), a check offered as an example and not for production. The TypeScript version needs no `try` block. After swapping each backslash for a slash, as a browser would read it, it falls back to an empty host when parsing fails:

```typescript
const parsed = URL.parse(withScheme.replaceAll("\\", "/"));
const host = parsed?.hostname ?? "";
const listed = ALLOWED_HOSTS.some((name) => host === name || host.endsWith(`.${name}`));
return (parsed?.protocol === "http:" || parsed?.protocol === "https:") && listed;
```

The Python version returns `False` when `urlsplit` raises `ValueError`.